# Glossary: five names that Ruby developers meet in the Anthropic SDK

**`system_:`** is the argument that carries the system prompt in a Claude API request. The trailing underscore is deliberate. Ruby already has a `Kernel#system` method, and the SDK spells the argument `system_:` to avoid shadowing it.

**`cache_control`** is the marker that requests prompt caching. When a system prompt is cached, `system_:` holds an array of text blocks, and the marker belongs on the last block of that array:

```ruby
system_: [
  { type: "text", text: long_system_prompt, cache_control: { type: "ephemeral" } }
]
```

**`OrHash`** is the SDK's type alias that lets plain hashes work. It is the reason the block above can be an ordinary hash literal.

**`Anthropic::BetaFallbackState`** is the per-conversation object used when the SDK itself retries a refused request. That happens through `Anthropic::BetaRefusalFallbackMiddleware`, on providers that have no server-side refusal fallback. Create one with `Anthropic::BetaFallbackState.new` for each conversation, and hand the same object to every `client.beta.messages` call of that conversation:

```ruby
state = Anthropic::BetaFallbackState.new
# on each client.beta.messages call in this conversation:
#   request_options: {fallback_state: state}
```

**`Anthropic::Errors::APIStatusError`** is the exception to rescue when code has to classify a failed API call. Its `.type` field holds a Symbol that names the kind of failure, for example `:rate_limit_error` or `:overloaded_error`. Those two values are examples, and other types exist.

```ruby
begin
  client.messages.create(...)
rescue Anthropic::Errors::APIStatusError => e
  puts e.type
end
```